**Does Claude Sonnet 5 have a standard answer length I can design my UI around?** I assumed every model has a typical verbosity and sticks to it.

**Answer:** It doesn't have one. Claude Sonnet 5 sizes each response to how complex the task is instead of defaulting to a fixed verbosity. A simple lookup, such as asking what a function returns, usually gets a shorter reply. An open-ended analysis, such as weighing two database designs, usually gets a longer one. A layout that expects every answer to fill about the same space will see both. When your product relies on a particular output style or level of verbosity, you might need to tune your prompts so that they describe the length and style you want.